For a Java meeting-notes service, a developer wants a metrics counter broken down by which Claude API version each call uses. Her request hook never found that value among the headers, so she hard-coded a label and left a comment to update it by hand.

Upgrading the Claude API Java SDK to the release for API version `2026-10-21` removes the need for the label. Her hook is an interceptor, code that handles each request on its way out. In v2 the backend attached the default `anthropic-version` header only after interceptors had finished, which explains why it was missing. The newer client adds the default header before interceptors run, so they see it.

One warning comes with the new order. An interceptor that sets its own version must use `replaceHeaders`, because `putHeader` now adds a second value:

```java
request.toBuilder()
    .replaceHeaders("anthropic-version", version)
    .build();
```